`--scope user` on Claude Code's `claude mcp add` command registers a Model Context Protocol (MCP) server once and makes it active in every project you open. The server remains private to you. This example adds the hosted Claude Code documentation server, reached over HTTP, at user scope:

```bash
claude mcp add --scope user --transport http claude-code-docs https://code.claude.com/docs/mcp
```

If the same server already exists at `local` scope, remove that entry first so it has only one definition.